For a neighborhood tool-lending app, a developer wrote four separate helper endpoints: one runs tests, one builds, one searches code and one lists processes. Each new chore means another wrapper for Claude to call.

The Claude bash tool (`bash_20250124`) replaces those wrappers with a single tool on the Messages API. Claude names a shell command in a `tool_use` block, and the app runs it in its own persistent session. One command can chain steps with `&&` or a pipe, so the four chores map onto common patterns:

```bash
pytest && coverage report
npm install && npm run build
find . -name "*.py" | xargs grep "pattern"
ps aux | grep python
```

The app runs whatever Claude requests, so each command counts as untrusted input. It should run in an isolated container or virtual machine as the least-privileged user that can do the work, validated with an allowlist rather than a blocklist.